The time-matters sentence and elapsed-time clock (a marker such as `[elapsed 252s]`) cut a single Claude Opus 5.5 agent's averages on Humanity's Last Exam by 43% for time and 37% for cost. The cause was a few very long questions that ended early. The score effect depended on the grader: Claude Opus 5 saw no clear change (0.9 points lower), whereas Claude Opus 4.6 saw a drop of 1.9 points (95% interval 0.2 to 3.7 lower).